# Questions on reliability and debugging in the Cloudflare Containers demo

The Cloudflare Containers demo in anthropics/claude-quickstarts uses a Worker to claim managed-agent sessions from a self-hosted environment's work queue and gives each session a container.

**What if a webhook delivery is lost?**
The queued work is picked up by a later one. The `session.status_run_started` webhook only wakes the Worker, which then drains everything queued, so one delivery recovers any that were missed.

**What if the same delivery arrives twice?**
The Worker deduplicates by event ID in the isolate's memory, with separate tracking for "handled" and "in flight". Because Cloudflare may serve a retry from a different isolate, the check is best effort. Correctness rests on two other properties: the server claims a work item atomically, and a session's container is get-or-create.

**Could Cloudflare reclaim the VM in the middle of a session?**
`SandboxContainer` (`src/container.ts`) exists to prevent that. This Durable Object, keyed by session ID, owns one container and its lifetime. By streaming the session's status it renews `sleepAfter`, so the VM stays up under a live `ant beta:worker run`.

**What decides that a session is idle?**
The `ant` CLI does. It applies `--max-idle 60s` after `session.status_idle` with `stop_reason: end_turn`. Any other event resets the clock.

**How can a running container be inspected?**
With `ssh = { enabled = true }` in `wrangler.toml`, `wrangler containers ssh` opens a runner while you debug. The README advises turning that off for anything real.

**What is inside the image?**
`container/Dockerfile` builds on `debian:12-slim` and adds `ant` (pinned by `ARG ANT_VERSION`), `rg`, `git`, `curl` and `jq`, all running as a non-root `sandbox` user.